**Q: I came across a plugin called AWS Context. Is that actually from Amazon, or is it a third-party project borrowing the name?**

It comes from Amazon. The Claude marketplace lists AWS Context as a plugin at claude.com/marketplace/plugins/aws-context, and the maker named on that page is Amazon Web Services. The same listing also shows the "Anthropic verified" label next to the plugin's description. Two companies therefore appear on the page in different roles: Amazon Web Services is credited with making AWS Context, while Anthropic's name appears in the verification label that the plugin carries in the Claude marketplace.